**Q: I set `OTEL_LOG_TOOL_CONTENT=1` expecting every Claude Code tool's output in my traces. Bash shows up, Edit never does. Why?**

That variable alone doesn't cover Edit or Write. In Claude Code's OpenTelemetry traces (beta), `OTEL_LOG_TOOL_CONTENT=1` allows a `tool.output` span event on the `claude_code.tool` span for Read and Bash calls. On Claude Code v2.1.283 or later, it also covers MCP tools, WebFetch and WebSearch. Edit and Write calls need a second variable:

```bash
export OTEL_LOG_TOOL_CONTENT=1
export OTEL_LOG_TOOL_DETAILS=1
```

Be aware that `OTEL_LOG_TOOL_DETAILS` isn't scoped to Edit and Write. Turning it on also adds tool arguments elsewhere in the telemetry, so check what else it exports before enabling it just for these two tools.